`last_revoked_reason.type` says why a `disconnected` user profile lost its link to your Claude Platform OAuth app (beta). The value `revoked_by_admin` points to the customer's side: a member of their organization with the Admin or Billing role unlinked your app. The value `revoked_by_app_owner` points to yours: your organization or your back end unlinked the customer. Both are examples rather than a full list, so code should tolerate other values from `GET /v1/user_profiles/{id}`.